Fanning out across files or independent items can benefit from parallel subagents, the agents to which a model delegates work. Anthropic recommends asking for this explicitly. Its sample instruction tells the model to launch several subagents in one turn when reading multiple files or covering many items, and to launch none for work that fits in a single response, such as refactoring a function already in view. The request is needed because, as Anthropic reported in April 2026, default subagent spawning dropped from Opus 4.6 to Claude Opus 4.7.